A workflow run's threads in Claude Managed Agents (beta) are ordinary session threads, with `type` `session_thread`. The server creates them as the dynamic workflow needs them. A client can list, read and stream each one just as it would any child thread. It can't send input to such a thread, and it can't interrupt one by its ID. The way to stop a run's threads is to ask the session's agent to stop the run.